**`__init__` and `close()` in a Python computer toolset subclass**

`__init__` and `close()` frame the life of a driver built on `BetaAbstractComputerToolset20260801`, the beta computer use class in the Claude Python SDK. The constructor forwards its options and stores `display`, your own wrapper around a VNC client, `xdotool`, or similar. `close()` calls the base class first so that no call is still using the desktop.

```python
from anthropic.tools.computer import BetaAbstractComputerToolset20260801

class MyDesktop(BetaAbstractComputerToolset20260801):
    def __init__(self, display, **options):
        super().__init__(**options)
        self.display = display

    def close(self) -> None:
        super().close()
        self.display.close()
```

`BetaToolsetCallContext` and result types share that module. Input types such as `BetaComputerKeyInput` come from `anthropic.types.beta`.